**Claude's Adobe connector: Photoshop only?**

It reaches beyond Photoshop. The connector is called Adobe for creativity, and it offers more than 50 tools across Adobe's Creative Cloud apps. Anthropic's Claude changelog names Photoshop, Premiere, and Express among the apps included, so someone who works in Premiere or Express is covered as well as a Photoshop user. Adobe for creativity is one of the creative-tool connectors that link Claude to software people already make things in, a group that also includes Affinity by Canva and Blender.